# Briefing for a security reviewer: what a federated Claude API token can do

You have been asked to approve Workload Identity Federation for calls to the Claude API. These are the points that bound the risk.

**What is stored?** No static secret is. The workload proves who it is with a short-lived OpenID Connect token from an identity provider that the organization already runs, such as AWS IAM, Google Cloud, or another standards-compliant OIDC issuer. Nothing static is minted, saved in CI, or rotated.

**Who does the token act as?** It acts as a service account (`svac_...`), a named non-human identity that lives at the organization level. The account has no email, password, or Console login. A workspace API key *is* a credential, while a service account *has* credentials, either federated tokens or service account keys. Each workload authenticates under a name, which makes it easier to audit which workloads acted as which account.

**Where does it work?** Each federated token is scoped to a single workspace. That workspace's rate limits apply to it and its usage is attributed there, exactly as for an API key.

**How much can it do?** The federation rule, the resource that maps matching JWTs to a service account, sets the OAuth `scope`. The default, `workspace:developer`, grants the same access as a workspace API key, so federation with default settings does not narrow permissions.

**How long does it last?** The rule's `token_lifetime_seconds` accepts values from 60 to 86,400 and defaults to 3,600, which is one hour.

**What remains exposed?** Short-lived tokens limit the harm of a leak, but the scheme is only as strong as the identity provider that signs the JWT. Pair it with the controls that provider supports: workload identity binding, conditional access, and audit logging.